Two leftovers turned up after a film festival's developer cleared last year's material from Claude Enterprise. A screening-schedule widget built in a deleted conversation still exists, and a recurring job from the deleted workspace is still there as well.

Each needs its own removal step. The widget is a code artifact. The Compliance API's Delete chat leaves code artifacts that Claude created in the chat, along with those a user created by sharing content from it. Delete code artifact is the endpoint that removes them.

The recurring job is a Cowork scheduled task in a classic project. Delete project does not delete such tasks, and no Compliance API endpoint does. The user who owns the task can delete it in claude.ai, so the developer's script cannot finish this part and has to hand it to that person.